**Where the tests of Claude Code Action live and how they run**

Integration tests and unit tests are split across two repositories: `install-test` handles integration testing, while the unit tests sit beside the action's code. To run those unit tests, a contributor uses `bun test`, since the runtime is Bun rather than Node and `jest` is not the test command. Types are checked with `bun run typecheck`, code is formatted with prettier through `bun run format`, and `bun run format:check` checks the formatting. These are the development commands of anthropics/claude-code-action, the repository for Claude Code Action.